**How to verify Step 4 output from the clinical-trial-protocol skill**

The clinical-trial-protocol skill in Anthropic's anthropics/healthcare repository gives Claude quality checks to run before finalizing Step 4, the Clinical Protocol Operations and Statistics stage. A person reviewing the output can use the same criteria.

1. **Locate the new files.** Step 4 creates `waypoints/04_protocol_operations.md`, which holds Sections 8-11, and `waypoints/02_sample_size_calculation.json`, which holds the sample size results.

2. **Count the safety subsections.** Section 8 must contain all 9 subsections on adverse events and serious adverse events (AE/SAE), numbered 8.3.1-8.3.9.

3. **Count the statistical subsections.** Section 9 must contain all 10 of them, numbered 9.4.1-9.4.10.

4. **Compare the sample size figures.** The numbers in the sample size section should be the actual values from the calculation JSON file. The calculation itself should have completed successfully, or else the fallback should appear with its disclaimer.

5. **Review the last two sections.** Section 10 has to include all operational subsections. Section 11 has to offer 30-60 references, grouped by category.

6. **Open the protocol metadata.** In `waypoints/02_protocol_metadata.json`, step 4 should be marked complete and `waypoint_files` should have been added.

7. **Open the intervention metadata.** In `waypoints/intervention_metadata.json`, the `completed_steps` array should now include "04-protocol-operations", and `protocol_status` should read "sections_complete".